An in-house lawyer at a manufacturing company signed a contract with Anthropic some time ago. Engineering now plans to point the desktop app at Amazon Bedrock, and she wonders whether to file the Anthropic contract as no longer relevant.

She should keep it active. The plan describes Claude Desktop on third-party (3P) mode, in which model inference goes through a provider that the customer configures. In that mode, the company's existing commercial agreement with Anthropic continues to apply to its use of the Claude Desktop application. The one exception is where the company and Anthropic have mutually agreed otherwise, so she should check whether such an arrangement exists. With Bedrock configured, two relationships run side by side: the provider agreement covers inference usage and its billing, while the Anthropic agreement covers use of the app.